A cleanup script for a museum's exhibit-caption agent sends a stop signal and tries to remove the session on the very next line. Sometimes the removal doesn't go through, and the developer has been rerunning the script by hand.

The museum runs Claude Managed Agents (beta) on Claude Models on Google Cloud (Anthropic managed), where pulling Google Cloud access would not stop the session either. The missing step is a wait. A running session cannot be archived or deleted, and after `user.interrupt` a tool call in progress can still complete. An open workflow run can also keep the session `running`. The script should continue only when the session is `idle`.

Then comes a choice. Archiving keeps the history and blocks new events, which helps if curators want to review how a caption was produced. Deleting is permanent and removes the record, the events, and the sandbox.